**`"type": "sdk"` MCP entries** are skipped with a warning in Claude Code from version 2.1.274 onward. The rule covers entries found in `.mcp.json`, settings, plugins and agent files. The reason is that only an SDK host application can register in-process MCP (Model Context Protocol) servers. The field that marks such an entry looks like this:

```json
"type": "sdk"
```